Collaborating with Claude on projects as a group, and reaching internal knowledge through connectors, both happen in a workspace that teammates share. Everyone on the team can use it for those two purposes. Anthropic provides this shared workspace as part of the Claude Team plan and described it under the heading "Built for how teams work" in its update of January 28, 2026.